After retries and credential checks, a developer at an event-ticketing service still can't fetch one flagged support message through the Safety Cases API, and needs some other route to its text.

If the workspace has a Case bucket, look there for the message's Transcript. There's no need to browse the bucket blindly, because the Safety Case file records where the Transcript is stored, in this field:

```
transcripts[].object_key
```

The developer opens the Safety Case file, reads the `object_key` value from the `transcripts` entry, and retrieves the Transcript at that location in the Case bucket. When no Transcript exists, the fallback is the ticketing service's own logs. This route depends on the workspace having a Case bucket, and whichever record is used, the Safety Case still needs a response within its 7 days.